**Q: I've done payroll for years. What QuickBooks Payroll traps does the payroll-prep skill specifically guard against?**

The payroll-prep skill in Anthropic's Small Business plugin names three. First, employment status and the active flag are separate fields, so someone flagged active can still be not-on-payroll or on paid leave; Claude is told to read both before including anyone. Second, one employee can carry many pay rates, most of them at zero hours, so totals come from the rate with hours against it rather than the first one returned. Third, the employee roster is paged. Every page has to be read before totaling, because a partial roster silently shorts whoever fell off the end.